**Is plugin.json required for a Claude Code plugin?**

*I thought every Claude Code plugin must have a `plugin.json` or it won't load in the Agent SDK. My teammate's plugin has none. Is it broken?*

It can be perfectly valid. A plugin directory typically contains a manifest at `.claude-plugin/plugin.json`, but that file is optional. When the manifest is omitted, Claude Code auto-discovers the plugin's components from the directory layout, which can include `skills/`, `commands/`, `agents/`, `hooks/` and `.mcp.json`. Point the Agent SDK's `plugins` option at the plugin's root directory and check the `plugins` list in the init message to see whether it loaded. If you do include a manifest, place it inside the `.claude-plugin/` folder and make sure its JSON syntax is valid.